The `connect` subcommand under `ant beta:sessions` takes a session ID and links the terminal to that Claude Managed Agents session, which must already exist:

```sh
ant beta:sessions connect sesn_011CZkZAtmR3yMPDzynEDxu7
```

This command of Anthropic's `ant` CLI loads the transcript so far and then follows it live. From the same view, a person can send a message, interrupt the agent, or allow or deny a tool call that is waiting for approval. Sessions that are `terminated` or archived open in read-only mode.